**Ownership map: who fixes which Safety Cases API error**

Suppose an organization on Claude Platform splits its Safety Cases API work among four groups. This map routes each symptom to one of them. A message read is a request to read a flagged message.

**Integration developers** take the case in which all requests return 400. They confirm that the Compliance API is on and that each request carries the `anthropic-version` header. When the 400 comes from a message read, they pull `error.details.error_code` and hand the issue to the storage group.

**Key and storage owners** act on that code. With `cmek_key_disabled`, the customer-managed key refused the read. With `storage_bucket_unreadable`, the organization's bucket did. With `customer_storage_refusal_unattributed`, Anthropic can't attribute the refusal, so key and bucket both get inspected. This group also checks the workspace's customer-managed key, if there is one, when a message read keeps returning 503. After a fix for a 400, the read is tried again.

**Identity and network administrators** handle a 403 on a message read. The request needs an access token for flagged messages that has the `flagged_messages:read` scope, and the token's user or service account needs the admin role. `ANTHROPIC_API_KEY` and `ANTHROPIC_AUTH_TOKEN` get unset if they hold other credentials. If the organization has an IP allowlist, the request must come from a listed address.

**The contact for the Anthropic account team** raises two kinds of issue. One is a message-read 400 that outlasts the fix. The other is a 404 on every message read that continues after the credential, the limits on message reads, and a later retry have been checked. The questions to ask are whether Anthropic has turned on message reads for the organization, and whether the organization still has Anthropic's approval to turn off Anthropic Human Review.